# How to Work Through the Zoom Video SDK for iOS Skill

A developer building a custom video session in a native iOS app can follow the reading order set out by `zoom-video-sdk-ios`, a skill in the partner-built Zoom plugin in Anthropic's knowledge-work-plugins GitHub repository. The skill targets Zoom Video SDK apps that have full UI control, authenticate sessions with tokens, and handle media and participants through events.

Its "Start Here" list numbers nine files in this sequence:

1. Begin with `ios.md`.
2. Read `concepts/lifecycle-workflow.md` for the lifecycle workflow.
3. Continue to `concepts/architecture.md` for the architecture.
4. Study the example session-join pattern in `examples/session-join-pattern.md`.
5. Review `scenarios/high-level-scenarios.md`.
6. Consult the iOS reference map in `references/ios-reference-map.md`.
7. Check `references/environment-variables.md`.
8. Check `references/versioning-and-compatibility.md`.
9. Finish with `troubleshooting/common-issues.md`.

The sequence puts concepts before the example and scenarios, places the three references after those, and leaves troubleshooting for the end.

One more file sits outside the numbered list. Under a separate "Operations" heading, the skill links `RUNBOOK.md`, which it describes as a "5-minute preflight and debugging checklist." A developer who wants a quick check of an iOS video session, either as a preflight or while debugging, can open that runbook.

For material beyond the plugin's own files, the skill lists Zoom's documentation at https://developers.zoom.us/docs/video-sdk/ios/ and the API reference at https://marketplacefront.zoom.us/sdk/custom/ios/annotated.html as key sources.